**Bug triage: reports closed as expected behavior**

These tickets were filed against risk detection, which checks and flags agent sessions in self-hosted Claude Managed Agents.

**"A month-old session was never reviewed."** Checks reach back 28 days. A newer session is also left out when its agent wasn't selected by an administrator or when the session is very large. The remaining limit is on spend, at $2,000 USD a day at list prices.

**"A session is flagged, but no email came."** Medium risk sessions are flagged without email, and dismissed sessions aren't emailed. Provided that email is set up, a message goes out when a daily check finds new High risk sessions and when risk detection pauses an agent.

**"One fix can't be sent to Claude Code."** The recommended fix was to edit a memory. Fixes that change a memory or pause an agent come without a prompt. For a fix that has one, **Open in** under **Fix with Claude Code** hands it to Claude Code in the terminal or to Claude Desktop, asking for confirmation of the finding, the smallest change, and a wait for your approval.

**"I deleted a session and its review is still in the database."** Reviews have no expiry and survive session deletion. Setting `risk_detection.retention_age` and applying the change deletes them after some time, irreversibly.

**"The page loads, but every check fails immediately."** That server has `inference.provider` set to `gateway`, where the **Risk detection** page appears although no check succeeds.

**"Staging doesn't offer the feature."** Staging is set to reject calls with no workspace. Risk detection is unavailable in that setup, on servers set up for several tenants, and with your own authorization service.